Set `audience` in an Anthropic federation rule to precisely the string that the Google Cloud workload passes to the metadata server when it asks for an identity token. With the two values equal, the Workload Identity Federation (WIF) rule turns away Google tokens issued for other consumers instead of exchanging them for Claude API access. For a workload that requests `audience=https://api.anthropic.com`, the rule's `match` block contains this line:

```json
"audience": "https://api.anthropic.com"
```